An engineering manager at a logistics company gets a message from a junior developer who wants to add a tool for finding APIs to Claude. Before agreeing, the manager asks a simple question: has anyone checked who made it?

The marketplace page for Orbit by Postman API and MCP Server answers that in its developer tier field, which reads Verified. In the Claude marketplace, Verified plugins come from developers whose identity Anthropic has verified. The statement concerns who the developer is, and the page offers a "Learn more" link beside the tier for further detail.

The manager also wants to know what kind of tool it is. The same page files the plugin under two categories, Engineering and APIs, which fits its stated purpose of discovering APIs using Postman Orbit.